Superhuman Mail's Claude marketplace listing shows example requests for sending mail, checking read statuses and managing accounts. The sending example asks Claude to "forward the last invoice to finance@acme.co and say it’s approved". The read-status example is "who hasn’t opened the exec dinner invite yet?" The account example adds another address: "add maya@acme.xyz to Superhuman Mail".